Contractors at a design agency sometimes have their own account on a client's asset library, and sometimes rely on the agency's shared account. The developer wants the client-specific login preferred and has started writing code to strip out duplicates before each run.

Claude Managed Agents (beta, header `managed-agents-2026-04-01`) already settles such overlaps. A vault is a stored collection of credentials, and a session can reference several through `vault_ids`. When more than one of them contains a matching credential, the first vault with a match wins. Placing the preferred vault first expresses the priority, as in this Python call:

```python
session = client.beta.sessions.create(
    agent=agent.id,
    environment_id=environment.id,
    vault_ids=[contractor_vault.id, agency_vault.id],
    title="Brand asset cleanup",
)
```

If both vaults hold an MCP credential for the library's `mcp_server_url`, the contractor's is used. If only the agency vault has one, it is the first match and supplies the token.